**`initial_events` in Amazon Bedrock sessions without S3**

`initial_events`, the list of opening messages in a Claude Managed Agents create-session request on Amazon Bedrock (beta, `POST /anthropic/v1/sessions`), can tie the outcome of the request to the sandbox. In a session that has neither an S3 resource nor an S3 skills folder, a request with this field can wait for the sandbox to start. If the sandbox does not start, the request can fail.